When a page comes in, the Rootly plugin for Claude can gather what surrounds it starting from the alert's short ID. From that ID it retrieves the record of the Rootly alert along with its event timeline, finds related alerts that share the same group, and brings in the incident the alert is attached to, if there is one. This triage is the job of the plugin's `alert`.